A technology analyst is writing about Anthropic's protections for large business customers and wants to know which feature mattered most to a firm that saw them early. KPMG had an early look at Enterprise Frontier Safeguards, Anthropic's offering for detecting sophisticated misuse. In a November 2026 interview, KPMG's Todd Lohr said data retention stood out: "how we will be able to keep the data within our organization and still have access to frontier models." He called this critically important because KPMG is the trustee of its clients' data in some of the most sensitive, regulated environments. Lohr wanted clients and the firm to benefit from combining that data with AI, but at all times in view of how clients want their data used and what KPMG can use it for.